**A resumed session that opens on your default model**

Resuming in Claude Code usually restores the model a session was saved on. One exception arises when an environment variable is supplying your default starting model, because resumed sessions then begin on that same model. The variable is `ANTHROPIC_DEFAULT_MODEL` (v2.1.236 or later). To resume on a specific model anyway, pass `--model` or set `ANTHROPIC_MODEL` along with `--resume` or `--continue`.